**Claude refused a long conversation. Must I pay for caching again on another model?**

*As far as I know, switching models after a refusal means a second cache bill for the whole history, with no way around it.*

Claude Platform has a feature for this case, called fallback credit. It lets you retry a refused request on another model without paying to cache the conversation twice. It's in beta, under the header `fallback-credit-2026-07-01`.

Send that beta on the first request. A refusal can then carry a credit token, which you pass as `fallback_credit_token` on a retry to a permitted fallback model within 5 minutes. Only the part that the first model read from its cache is credited. The token can be `null`, most commonly because the request read nothing from the cache.